**Deciding whether to take AI Fluency for Scientists (beta)**

AI Fluency for Scientists is a beta course on Claude Academy. It is a structured program that teaches scientists to approach their work in an AI-fluent way. Four questions settle whether it fits.

*Do you work in the life sciences?* The course is written for working life scientists, and it names three kinds: bench, computational and clinical. A researcher at the bench belongs in its audience as much as someone whose work is computational.

*Have you used AI before?* The answer does not matter, because no AI experience is needed.

*Can you spare the time?* The whole program is 40 lessons and runs about 3 hours. Individual lessons last between 2 and 7 minutes, and most of them are hands-on exercises carried out in Claude, so expect to spend much of that time working with Claude.

*Do the outcomes match what you want?* The course sets out three abilities for its learners:

- getting help with the analysis of sensitive data without sharing the data itself
- asking for answers that can be checked, with the code, assumptions and sources shown
- handing off an entire workflow and then testing whether the result can be trusted

One limit matters for anyone who wants a credential: AI Fluency for Scientists awards no completion badge. A life scientist who wants those three practical abilities is the intended learner, while someone whose main aim is a badge will not get one from this course.